After checking its customer list, a company that makes a game-dialogue writing tool finds that several small studios don't qualify for the safeguards option it is about to launch. A developer starts drafting emails to close those accounts.

The emails aren't needed. The tool is classified as a promptable offering, so it can serve only eligible end customers with Enterprise Frontier Safeguards (EFS). An end customer is a customer of the company that offers Claude through its product. Being ineligible rules out EFS for those studios, but it doesn't rule out service. A promptable offering's other end customers can still be served with standard data retention and human review.

The result is two groups using the same tool on Claude: eligible studios served with EFS, and the remaining studios served under standard data retention and human review.